**Q: My Zoom Video SDK Linux app gave me error 1004. I believe that means my token expired. Am I reading it right, and what are the neighbouring codes?**

You are. Code 1004 is Auth_Expired_Token, meaning the token expired. The Zoom plugin's Video SDK Linux guide lists four authentication errors in total:

- 1001, Auth_Error: authentication failed.
- 1002, Auth_Empty_Token: no token was provided.
- 1003, Auth_Wrong_Token: the token is invalid.
- 1004, Auth_Expired_Token: the token expired.

Code 0 is Success and means that the operation succeeded. Codes 1002 to 1004 each name a specific token problem (missing, invalid or expired), while 1001 reports only that authentication failed.